The head of a small demand-generation team keeps hearing that everyone means to automate their chores but nobody finds the hours. One answer comes from how Anthropic field marketer Adam Ward's weekly sales digest got started. As he wrote on August 24, 2026, it began at an Anthropic marketing hackathon, which was dedicated time set aside to rebuild repeatable processes and workflows with Claude Code. Ward huddled with his team, and they gave one hour to the problem of keeping sales reps up to date, which he said made all the difference. His view is that casual, often peer-led learning opportunities like hackathons allow experimentation and exploration that people wouldn't otherwise carve out time for in their day-to-day work, and he said his own team was no exception.